**Signing in to Foundry without an API key**

Noah's team signs its services in with Microsoft Entra ID, and he would like his Ruby service to reach Claude in Microsoft Foundry the same way, with no API key to store.

`Anthropic::FoundryClient` in the Anthropic Ruby SDK supports this through `azure_ad_token_provider`, passed instead of an API key. The value is a callable that returns an access token for the scope held in `Anthropic::FoundryClient::ENTRA_ID_SCOPE`:

```ruby
anthropic = Anthropic::FoundryClient.new(
  resource: "example-resource",
  azure_ad_token_provider: -> { fetch_entra_id_token(scope: Anthropic::FoundryClient::ENTRA_ID_SCOPE) }
)
```

Noah supplies `fetch_entra_id_token` himself. The client invokes the callable on every attempt, retries included, so a version that requests a new token each time would repeat that work constantly. He makes the function cache its token and fetch another only when the current one is close to expiry.